An auction house's lot-search service has the hostname `ai.mongodb.com` written as a constant in its HTTP code. A colleague hands over a fresh credential and mentions that this one is tied to a geographic area. The developer has to decide whether the constant still applies.

The service gets embeddings, vectors that represent the meaning of text, from Voyage AI by MongoDB, the third-party provider that Claude Platform's embeddings guide covers because Anthropic has no embedding model. Its credential is a model API key from MongoDB Atlas, and the key's scope determines the host. Atlas model API keys work with `ai.mongodb.com`, with one exception: a key scoped to a geography uses the endpoint of that geography.

The old unscoped key matches the constant. The new key calls for its geography's endpoint, so the hostname should change together with the key.